"Company context", in the Common Room `watchlist` skill, means what the user's company sells and who it sells to (its ICP). The skill tells Claude to load it only when a step uses it for fit, ICP or positioning, and not for plain lookups. The first place to look is `Me.company`, which gives the company's name, domains and a summary. If that is empty, Claude is to look the company up as an Organization and then search the web. When neither helps, it asks the user once per session.